Eight sites of a construction contractor each have their own link from Claude to local equipment logs. A developer tries to add a ninth, and claude.ai answers "Limit of 10 tunnels reached". Eight is less than ten, so the message looks wrong.

The count is broader than the developer assumed. A Claude Enterprise organization can have at most 10 MCP tunnels, and every tunnel that isn't archived counts. That includes each research preview tunnel in claude.ai. In this case, two research preview tunnels from an early experiment were never archived, which brings the total to 10.

Because archived tunnels are left out of the count, archiving one that's no longer in use frees a slot for the ninth site.